Each day, Admins and higher roles on a seat-based Claude Enterprise plan receive an email covering every outstanding usage credit request in the organization. To act on them, an Admin or Owner goes to Organization settings > Usage, sees who asked, which seat they hold and when the request was made, and selects "Increase limit" for those to be approved. That list opens from "Review requests".